A stargazing companion app on Claude Sonnet 5.6 freezes every request option when a chat begins. Its developer heard that changing things mid-conversation invalidates Claude's earlier reasoning, so users asking for a full observing plan get the same small output limit as a quick question.

The freeze is broader than needed. The prefix check that the Claude API runs on returned thinking blocks compares only three things: `system`, `tools` and messages. Request parameters sit outside it. `model`, `effort`, `max_tokens`, `tool_choice`, `metadata`, `thinking.display` and other parameters can differ from one turn to the next without counting as a change.

The app can raise `max_tokens` or `effort` for the observing plan and lower them afterward. What should stay fixed is the system prompt, the tool definitions and the earlier messages. On Claude Sonnet 5.6, a request that fails the check gets a 400 error unless `prefix_mismatch_behavior` chooses another outcome.